When the written report is not wanted, the forecast can be read from `outputs/work/project/sim/results.json`, where `pts_overall` gives the probability of technical success. Getting this shorter run takes the line `Stop after phase: 4` under the RUN SETTINGS heading of the starting request, which leaves out phase 5, Report. The option belongs to Clinical Trial Forecast, the skill in Anthropic's `anthropics/life-sciences` repository.